**Spotting incomplete tool input after a cut stream**

Tool input collected from Claude Agent SDK partial message events can be unfinished if the stream broke while Claude was generating the call. The sign is ordering: the message's `message_stop` event appears and the tool call's block was never closed. In that case, consider the accumulated input incomplete. This happens because a cut stream closes the open block only when it isn't a tool call; a text block gets its closing event and a tool call does not. The closing event in question is `content_block_stop`. Cut streams deliver `message_stop` from Claude Code v2.1.290.